**Marketplace symlink rules and shared plugin files**

The marketplace symlink rules in Claude Code determine which symlinks may lead outside a plugin. They give plugins in the same marketplace a way to share files: create a symlink inside the plugin directory that follows those rules. Declaring a component path that points outside the plugin, such as `../shared-utils`, is no substitute, because Claude Code drops that path with a "path escapes plugin directory" error. A symlink that the rules don't allow is rejected the same way.